**Letting Claude browse a large repository without oversized reads**

Some repositories hold generated files and long logs, and returning one whole can put far more text in a `tool_result` than the task needs. The Claude API text editor tool has a single read command, `view`, and two controls over its size.

The first control is set by the developer. Adding the optional `max_characters` field to the tool declaration caps `view` output:

```json
{"type": "text_editor_20250728", "name": "str_replace_based_edit_tool", "max_characters": 20000}
```

In Java the tool is declared through the typed builder `ToolTextEditor20250728` in `com.anthropic.models.messages`, and the remaining statically typed SDKs follow that naming pattern.

The second control arrives per call. Alongside the `path`, a `view` request may include an optional `view_range`. The same command serves two kinds of target: a file yields its contents, and a directory yields its listing.

Reading needs the same path discipline as writing, because the application executes the call and `path` is untrusted model output. In Python, canonicalize with `pathlib.Path.resolve()` and confirm `.is_relative_to(root)` before touching anything:

```python
target = (root / model_path).resolve()
if not target.is_relative_to(root):
    raise ValueError("outside the project root")
```

Here `root` is the fixed, already resolved project directory and `model_path` is the value Claude supplied. Later steps use `target`; the raw value is never handed to `open()`, `writeFile` or `unlink`. Requests are rejected when they escape by `..`, by symlink or by an absolute path outside the root. URL-encoded traversal such as `%2e%2e%2f` must be rejected too, which this snippet does not yet test for.